**What a drawing test does and doesn't prove**

Before shipping a redesigned pane, Kwame, who leads an internal tools group, asks whether a passing test means his Claude Code mod will work and look right in the Desktop app. His test only draws the pane and asserts nothing.

Two steps are missing. First, an element tree, the nested elements a `ui.render` hook returns, may not be valid for the app named in the `surface` field of `$.ui.mount`. To catch that, the test should use `find` to check for an element the hook adds:

```typescript
// ui is the handle from $.ui.mount with surface: 'desktop'
expect(await ui.find({ key: 'more' })).toBeDefined()
```

Second, a test run with `claude plugin test` doesn't check how the app paints the tree. Kwame should still open a real session and look at any new layout himself.